**Q: No Marketing Hub Professional here. Any way to still schedule the posts canva-creator made?**

There is a CSV fallback. When HubSpot social staging isn't available because your plan lacks Marketing Hub Professional, the canva-creator skill in Anthropic's small-business plugin tells Claude to export a scheduling CSV that you can import into Buffer, Later or another scheduler of your choice. The column headers, followed by the skill's example row, are:

```
Date,Time,Channel,Caption,ImageURL,Status
2026-06-03,10:00 AM CDT,Instagram,"Summer Sale: 30% off candles ☀️ ...",https://canva.com/export/...,Scheduled
```

Claude is then to say: "I've prepared a scheduling CSV since your HubSpot plan doesn't include social staging. You can import this into Buffer or Later." The file path follows that message.